When planning what a Skill's scripts may do in a Claude API request, rule out two things from the start: contacting anything over the network, and installing a package while the task is running. A script that calls a remote service for exchange rates, for instance, has no connection to use. These limits come from the sandboxed container in which Agent Skills run on the Claude API.